**Handover memo: the inventory job for our Claude Platform organization**

To the engineer taking this over: the job writes a weekly inventory of how our organization is configured. It has three parts, and each depends on a different piece of Claude Platform documentation.

*Federation objects.* The first part records service accounts, federation issuers and federation rules. All three are managed by the WIF Admin API, so any change to how we handle them should be checked against `https://platform.claude.com/docs/en/manage-claude/wif-admin-api.md`.

*Rate limits.* The second part captures limits at two levels. The Rate Limits API supplies report endpoints for the organization as a whole and for workspaces. Those endpoints take filters, which is the thing to use if a team asks for a narrower report. The endpoints and their filters are described at `https://platform.claude.com/docs/en/manage-claude/rate-limits-api.md`.

*Request and response details.* The third part is the shared code that calls the Admin API, the organization management API, and parses its answers. When you need to know what parameters an endpoint accepts, what it returns, or how to page through results, go to the Admin API reference. Docs URLs that end in `.md` return Markdown, so you can pull it in a terminal:

```bash
curl https://platform.claude.com/docs/en/api/admin.md
```

One open item remains. The parsing code was written when our lists were short, so compare it with the pagination described in that reference.